**What did I change to trigger `previous_message_not_found`?**

Got this from the beta Messages API and I've been diffing my payloads for an hour looking for what I altered:

```json
"diagnostics": {
  "cache_miss_reason": {"type": "previous_message_not_found"}
}
```

**Answer:** Possibly nothing. The `cache_miss_reason` field normally explains why the prompt cache could not fully reuse the prefix from an earlier request, which you point to with `diagnostics.previous_message_id`. The type `"previous_message_not_found"` (the `BetaCacheMissPreviousMessageNotFound` object) means that the API has no stored record of the request that this ID references. It does not mean that your current request changed. Changes to `model` or `speed`, `system`, `tools`, or earlier `messages` each have their own reason, and this response is not reporting any of them.